Admins in Claude Enterprise can't guarantee by default that a connector is live for a group, because each member has to connect their own account. Provisioning access centrally through the organization's identity provider (IdP) closes this gap: after the connector is enabled, in-scope members receive it automatically at first login, and their existing IdP groups and roles determine their permissions. The feature is Enterprise-managed authorization, or EMA. It depends on the connector's provider having built support, so some connectors on an organization's list will keep requiring members to connect themselves.